`/v1/organizations/rbac_groups/{rbac_group_id}/members` is the membership path of a group in the Claude Enterprise Admin API. A `GET` on it lists the members (scope `read:rbac_groups`), and a `POST` with a `user_id` adds one person (scope `write:rbac_groups`). Removal uses a longer path that names the user: `DELETE /v1/organizations/rbac_groups/{rbac_group_id}/members/{user_id}`, also under `write:rbac_groups`. For groups with `source_type: "scim"`, the add and the removal each return 400, since the identity provider controls who belongs to them.